`claude remote-control --help` prints the flags of the `remote-control` command in your terminal. That command runs server mode for Remote Control, the Claude Code feature that connects claude.ai/code or the Claude mobile app to sessions on your machine. Before Claude Code v2.1.302, running it without an eligible sign-in returned an error instead of the flag list.

```bash
claude remote-control --help
```